**Q: I assume the siege skill in math-proof searches the web for known results while it works. Is that how it goes?**

No. The frontmatter of the math-proof siege skill, a Claude Code skill in Anthropic's claude-plugins-official repository, disallows the web tools along with the tool for asking the user questions:

```
disable-model-invocation: true
disallowed-tools: WebSearch, WebFetch, AskUserQuestion
```

Its allowed tools are Read, Write, Edit, Glob, Grep and Agent, plus a narrow set of Bash calls. Those Bash calls cover the skill's bookkeeping script, `scripts/ledger.py`, run through `python3` or `python`, and a fixed list of shell commands: mkdir, cp, mv, cat, test, ls, wc, cmp, grep, printf and echo. One entry in that list reads `Bash(python3 ${CLAUDE_SKILL_DIR}/scripts/ledger.py *)`.